`daily-production-report`, a skill in Anthropic's Claude for Manufacturing plugin, builds the morning production report. It covers output against plan, OEE (overall equipment effectiveness) with its three components shown separately, the downtime log ranked both by minutes and by frequency, scrap and downtime in dollars instead of counts, what moved since last week, and exceptions needing a decision today. For every exception it drafts one specific schedule move and traces what that move displaces. The plugin's README says a supervisor otherwise spends 60 to 90 minutes assembling this by hand.